`rfq-to-quote`, the Chain 1 skill in Anthropic's Claude for Manufacturing plugin, instructs Claude to load a member skill's SKILL.md before running that member's steps. The mapping is fixed:

- `../customer-inquiry-intake/SKILL.md`: steps 1 to 5, plus step 2 when the chain is re-entered on return
- `../data-consolidate/SKILL.md`: step 6, covering routings, actuals and the backflush check
- `../quote-build/SKILL.md`: steps 9 to 11

The return case exists because the chain pauses while the customer answers, and those answers come back in at step 2.